**The `tool_result` for a skipped computer action**

A `tool_result` block is required even for a computer `tool_use` that never ran. In a manual computer toolset (`computer_toolset_20260801`, beta) loop with the Anthropic TypeScript SDK, meaning one written without the tool runner, the actions after a failure in the same turn are skipped. Each skipped block gets a hand-built error result carrying its ID and `toolset_name`:

```ts
const { id: tool_use_id, toolset_name } = use;
results.push({
  type: 'tool_result',
  tool_use_id,
  toolset_name,
  is_error: true,
  content: 'Not executed: an earlier computer action in this turn failed.',
});
```